Lydia Hallie's August 2026 article on Claude Code sessions contrasts agentic coding tools with the tools that came before them. Until recently, she writes, coding tools were flat-fee or free, so an individual task had no price of its own. With an agentic tool like Claude Code it does, and one fix can cost different amounts. A session that greps the repo and reads a dozen files spends more tokens than one that reads only the two it needs, and the model also has to think about the ten unneeded files.